A 404 is what a Claude Enterprise caller gets after asking the Plugins API for another organization's plugin marketplaces with an ordinary key, since such a key is confined to its own organization's ID. The exception is a `read:org_audit` or `read:compliance_org_data` key created for all of a parent's linked organizations, which can target a child. Separately, a key that has no organization of its own must always say which organization to read. Both rules concern `organization_id`, a query parameter of `GET /v1/organizations/plugin_marketplaces`.